To raise the proxy's logging to `debug` on a live Claude Enterprise MCP tunnel stack, an operator edits one field and then applies the change, as with any setting edited on a running install. The deployment method decides where that `log_level` field, like every `mcp-proxy` field, is written. Docker Compose keeps it in `config/mcp-proxy.yaml`, and Helm keeps it in `values.yaml`, nested beneath `gateway.config`.